Coinbase, a cryptocurrency exchange managing $226 billion in quarterly trading volume, built agentic customer support systems powered by Claude, according to Anthropic's guide "Building Effective AI Agents." The guide reported that these agents handled thousands of messages per hour while maintaining 99.99% availability. It called that level of availability critical because customers need constant access to their funds.